To check the behavior of its EmailSearcher class, the email-agent demo in anthropics/claude-agent-sdk-demos shipped unit tests with its 1.0.0 release of 2025-08-01. Reporting on test coverage came with them, and continuous integration was set up in that version as well. The framework behind the demo's test suite was Jest.